**Q: Deleting a Claude vault on Google Cloud (Anthropic managed): what's the URL, and where does my workspace ID go?**

The workspace ID is part of the URL path, after the project and the `global` location. Here is the beta Delete a Vault request for that platform:

```bash
curl https://claude.googleapis.com/v1/projects/$ANTHROPIC_GOOGLE_CLOUD_PROJECT/locations/global/workspaces/$ANTHROPIC_GOOGLE_CLOUD_WORKSPACE_ID/invoke/v1/vaults/$VAULT_ID \
    -X DELETE \
    -H 'anthropic-version: 2026-10-21' \
    -H 'anthropic-beta: managed-agents-2026-04-01' \
    -H "Authorization: Bearer $(gcloud auth application-default print-access-token)"
```

The usual `/v1/vaults/$VAULT_ID` route follows `/invoke`, and `$VAULT_ID` is the `vlt_...` ID of the vault. This differs from the Claude Platform on AWS example, which passes the workspace in an `anthropic-workspace-id` header.